**Unified Claude experience and MCP App entry points**

The unified Claude experience combines chat and Cowork, and a user needs it to see MCP App entry points on the Artifacts page. An entry point is a mark on a connector tool that lets people open the tool's app without asking Claude. The message box reveals whether an account has the experience: if it offers a choice between **Chat** and **Cowork**, the account doesn't have it. The requirement applies to every user, including a developer testing their own app.